Sam, a student, is writing a command-line study buddy in async Python that stays connected to a flashcard server. He prompts for questions with a plain `input()` call inside an `async` function, and nothing else in the program runs until he presses Enter.

The cause is that `input()` blocks. Called directly, it holds up the asyncio event loop, the same loop that has to service the MCP (Model Context Protocol) connection. The chat loop in the Python client of the MCP client tutorial (2026-07-28 version, Python 3.11 or higher) moves the call to a worker thread with `asyncio.to_thread`, which leaves the event loop free while the user types.

```python
try:
    query = (await asyncio.to_thread(input, "\nQuery: ")).strip()
except EOFError:
    break
```

One side effect needs handling: on Ctrl-C, Python waits for that blocked thread unless the entry point runs `signal.signal(signal.SIGINT, signal.SIG_DFL)`.